Model self-knowledge prompts are two short additions that tell Claude which model is in use. The first supports correct self-identification and needs your model's name:

```text
The assistant is Claude, created by Anthropic. The current model is Claude Opus 5.6.
```

The second serves LLM-powered apps that have to specify a model string. It supplies the model's name together with its model ID, such as Claude Opus 5.6 and `claude-opus-5-6`.